# Design note: where a skill, plugin or artifact comes from

Several changes in Claude Code 2.1.361 (January 6, 2027) depend on the location or origin of the files involved.

**Names from added folders.** A folder added to a session can bring skills and commands with it. When one has a name that looks like the name of an MCP prompt (a prompt supplied by a Model Context Protocol server), the release changed it to run as `<folder>:<name>`. The folder prefix applies to those lookalike names.

**Copied config folders.** A session can run with a config folder that was copied, as happens on self-hosted runners. In such sessions, some plugins' pre-approved tools may turn off, and a warning appears. They stay off until two things have happened: the plugin is updated or reinstalled on the runner's host, and the runner is restarted.

**Symbolic links in a publish path.** The Artifact tool used to ask about such a publish on a card, which remote sessions can't always approve. It was changed to refuse a publish through a symbolic link and to tell Claude to retry from the real path.

**Skills saved to an account.** Saving a skill to a Claude account from `/skills` gained room. The ceiling rose to 2,000 files and 100 MB unpacked, from 200 files and 30 MB.